**Claude Code Base Action: testing changes to the action**

Claude Code Base Action runs Claude Code within GitHub Actions workflows, and its contributing guide asks for two kinds of testing when the action is modified. The first is a local run of the test script, `./test-local.sh`. The second is a run in a real GitHub Actions workflow: the contributor creates a test repository and points the workflow at their own branch of the action.

```yaml
uses: your-username/claude-code-base-action@your-branch
```